Ten minutes after the agency's administrator announces that Claude can now search Outlook and OneDrive, a caseworker replies that nothing has changed on his screen. His Claude app has been open since early morning.

Saving the **Microsoft 365** card on the Claude for Government Config page does not deliver the Microsoft 365 connector at that moment. The connector reaches a member's Claude Desktop at one of two points: the next time the app starts, or the next time the member signs in to Claude for Government. The caseworker has done neither since the card was saved, so he should quit and reopen Claude Desktop, or sign in again. After that he signs in with his own Microsoft account, and Claude can reach the content that he can already open in Microsoft 365.